Now and then, a podcast-hosting platform's attempt to identify a new user breaks partway, although nobody refused anything. The podcaster, who was adding the platform's connector in Claude, sees a blank error and has to start over.

Connector sign-up with Claude, part of the beta for signing in with Claude, handles this case in two stages. It applies when the platform's sign-in request, the one sent to `auth.claude.com` to ask who the person is, fails for a reason other than `access_denied`.

First, the authorization server keeps Claude's request, the saved request for access to the person's account, and offers to try again. Because the request is kept, the retry belongs to the same connection attempt. Second, if the sign-in still fails, the server redirects to the `redirect_uri` from Claude's request with Claude's `state` and `error=server_error`.